`NO_PROXY`, when deployed through Claude Code's managed settings for Claude Desktop local sessions, should name every host that must bypass the proxy. Hosts that your proxy auto-config (PAC) file sends direct are a typical example. If the deployment also includes a proxy address, keep `localhost`, `127.0.0.1`, `::1`, and `.local` in the list so that local requests avoid the proxy, such as those to an MCP server at `http://localhost`.